A game studio's shared HTTP wrapper adds `anthropic-workspace-id` to every call to Anthropic. An engineer reuses it to manage Claude in the studio's Slack, hoping to keep staging changes apart from production by switching that header. Switching it makes no difference, and she can't find a place to pass an organization either.

Both observations match how the Claude Tag API works. This beta API manages Claude Tag in Slack and is open to Claude Enterprise organizations only. It ignores the `anthropic-workspace-id` header, because nothing in Claude Tag belongs to a Claude Platform workspace.

The key decides where a request lands. The Enterprise Admin API key must belong to the Claude Enterprise organization as a whole, every request acts on that key's organization, and no request names one. Her staging and production calls, made with the same key, both act on the studio's organization.